Forecast Risk is the last section of the template in the StockPilot weekly-report skill, in Anthropic's anthropics/cwc-workshops repository. It covers SKUs where `promo_next_month=1` or `is_seasonal=1` and on-hand stock is under 14 days of cover, with one line per SKU stating the SKU, the reason and the recommended action. Its inputs are the flags in `/mnt/user/data/products.csv` and the computed days of cover.

```markdown
## Forecast Risk
SKUs where promo_next_month=1 or is_seasonal=1 and on_hand < 14d cover.
One line each: SKU, reason, recommended action.
```